**What state is `messages` in after the sample async loop crashes?**

*I want to persist the conversation after an exception in Anthropic's Python async tool loop for the Messages API. Safe to reuse?*

The loop's `finally` block tidies `messages` on every exit, including a failed request or an error during a wait. It adds the final results that the loop hadn't sent, stops the work behind each running call, and ends each of those calls with a `failed` result.

You won't find an unanswered wait call either. The loop stores a response only once every call in it has a result. A held wait call has none yet, so its response isn't in `messages` when the loop stops, and it needs no answer.